A team may want an agent's `bash` commands, file operations and code to execute on its own servers and still leave the agent loop to Anthropic. Claude Managed Agents (beta) supports that split. A worker polls outbound, and the tools run in a container under the team's control. The choice is made on the environment, the template that sessions reference, by giving it the type `self_hosted` in place of `cloud`:

```ts
config: { type: "self_hosted" }
```

This TypeScript fragment is the `config` argument of `client.beta.environments.create`. Egress then becomes the team's responsibility.